Each Monday, a community newsletter editor named Luis retypes his tone rules, pastes the town calendar link, and asks Claude for the same weekly roundup. He would like to set this up once.

A classic project in Claude Cowork covers each piece, because every project has four things of its own. Instructions hold tone, formatting, or rules that guide how Claude works on all tasks in the project, so Luis's tone rules go there. Scheduled tasks are recurring tasks specific to the project, which suits the weekly roundup. Context is what Claude references: a local folder, a linked chat project, or a pasted URL such as the town calendar. Memory lets Claude remember context from his work within the project.

A second newsletter could be a second project with its own instructions, scheduled tasks, context, and memory.